For privacy work in Claude that touches cookies, tags and consent, five tool names in one marketplace plugin are relevant. Cookies and tags appear in `fetch_cookies` and `fetch_tags`, banner status appears in `get_banner_status`, and consent appears in both `get_consent_privacy_policies` and `get_consent_updates`. The plugin that lists them is DataGrail, described on its listing as "Secure, production-ready AI orchestration for privacy."